**Importing `anthropic_beta_claude_tag_bundle_target`**

`anthropic_beta_claude_tag_bundle_target`, the Anthropic Terraform provider's resource for a Bundle attached to a Slack channel or Slack workspace, supports import. An existing attachment, called a Bundle Target, is imported with an ID made of two parts joined by a slash, in the form `<bundle_id>/<target_id>`. The `terraform import` command can be used for this, taking the resource address first and the quoted ID second:

```shell
terraform import anthropic_beta_claude_tag_bundle_target.example_beta_claude_tag_bundle_target '<bundle_id>/<target_id>'
```